The held-out split, in a `/claude-api hillclimb` search, is a set of evaluation tasks that the search never reads. `hillclimb` is the Claude API skill's command that lets Claude Code search for savings, and it judges whether to adopt a change on this split. Confirmation there exposes a change that fits only the tasks the search saw. In Anthropic's run on the tau2-bench retail benchmark, on earlier models, the prompt edits were caught in exactly this way.